**Doesn't Claude Tag Admin let me change everything?**

*My role has the Claude Tag Admin permission, which I took to mean full control. Yet editing Channels Claude can search gives me a permission error. Was my role set up wrong?*

The error doesn't show that your role is broken. **Claude Tag Admin** doesn't unlock every Claude Tag setting. Some of them, **Channels Claude can search** among them, need an Owner of your Claude organization even when your role includes that permission. When you try to change one, you see "You don't have permission to change this setting. Your previous setting is unchanged." Ask an Owner of the organization to make that change for you.